**Q: I'm a new student at a clinic that uses Anthropic's legal-clinic plugin, and honestly I can't tell when I'm supposed to reach for /client-comms-log. What situations is it for?**

The skill's own description names three. Use /client-comms-log when you are logging a call or a client email, when you want to review a case's communication log, or when you are asking "what did we tell [client] last time". The first situation writes to the record, and the other two read from it. The skill is also described as working alongside two other skills in the legal-clinic plugin (part of the anthropics/claude-for-legal repository): /client-letter, which generates letters to clients, and /status client, which produces client-facing status summaries.